**Honestly I learn best from arithmetic. Say I give Claude 100k tokens and a shell tool for a security audit. What does the balance look like after each call?**

Anthropic's example for task budgets (a beta Claude API feature, header `task-budgets-2026-03-13`, on supported models such as `claude-opus-5-6`) uses `task_budget: {type: "tokens", total: 100000}` and one `bash` tool, across a single three-request turn:

1. Claude thinks and emits a `tool_use`, 5,000 tokens in all, leaving about 95,000.
2. The `npm audit` result adds 2,800 tokens, and Claude spends 4,000 on thinking and a second tool call. That is 6,800, leaving about 88,200.
3. The grep result adds 1,200 tokens and the final report takes 6,000. That is 7,200, leaving about 81,000.

These balances appear only in the countdown the model receives; API responses don't report them.